**Our Owner just disconnected the workspace from Claude Tag. Claude went silent in channels, but a teammate says it still answers her DMs. How come?**

That is expected for a while. After an Owner disconnects a Slack workspace from Claude Tag, Claude stops responding in channels immediately. One-to-one direct messages follow a different timeline because they run on each member's own Claude account. They keep working until the deletion triggered by the disconnect removes that member's account link, the connection between their Slack account and their Claude account.

On Enterprise Grid, members' account links stay while another workspace in that Grid, or the Grid itself, is still connected to your organization.